The prefix check on Claude Fable 5.2 is a validation that a request can fail when the earlier content of a conversation has changed. A request that fails it gets a 400 error. Resuming a stored conversation after changing `system`, `tools`, or an earlier message can trigger the failure. For that reason, edits to the system prompt or to tool descriptions belong in new conversations only, and this covers removing lines from the prompt as well as adding them.